**Q: My Claude Agent SDK orchestrator fans work out to subagents, and a spawn just failed with `Budget limit reached`. I thought the spending cap only applied to the main agent?**

The cap covers subagents too. What they spend counts toward the same total that `max_budget_usd` (Python) or `maxBudgetUsd` (TypeScript) limits.

Two things happen once spend reaches the cap. Spawning another subagent fails with `Budget limit reached`, which is the error you saw, and Claude Code stops any background subagents that are still running.

These cap-enforcement behaviors require Claude Code v2.1.217 or later. For an agent that delegates heavily, size the budget for the main agent and all of its subagents combined.